**What log message tells me `mcp-proxy` loaded the new server certificate?**

On a Docker Compose install of a Claude Enterprise MCP tunnel, the proxy writes `TLS certificate reloaded`. After setup adds a certificate authority (CA) and the `openssl verify` check of `data/tls.crt` against `data/ca.crt` prints `OK`, run this from the deployment directory and repeat it until the line appears:

```bash
docker compose logs --since 1h mcp-proxy
```

Read the timestamp as well as the text. The command covers the past hour, so an earlier reload can show up, and only a line with a time after setup ran counts. If none has appeared after 2 minutes, create the proxy and tunnel client containers again.